**Model family or exact ID in `def.yml`**

The `model` key of a Claude Approvals classifier's `def.yml` takes a family name or an exact ID, and each carries a risk. If you name a family, such as `opus`, the classifier's model, cost, and answers can change without any pull request. If you name an exact Claude API model ID, the classifier stops loading when that model is retired. A classifier here is a question about a pull request that a Claude model answers. Claude Approvals is in public beta on Team and Enterprise plans.